A summary of a medical paper can be refined in three separate prompts: write the summary, then "Review the summary above for accuracy, clarity, and completeness. Provide graded feedback.", then improve the summary using that feedback. Anthropic offers this sequence in its November 10, 2025 article "Best practices for prompt engineering for 2026". The approach suits requests complex enough to need splitting into steps, iterative refinement, multi-stage analysis, work where checking intermediate results adds value, and cases where one prompt gives inconsistent results. Its name is prompt chaining.